Creating a billing record, updating one, or managing billing operations through an AI assistant is possible only when the required permissions are in place. That condition comes from the Claude marketplace listing of a connector built for handling billing and subscription data in natural language. Once it has those permissions, the Zoho Billing MCP connector can carry out all three kinds of action: create, update and manage.